**NetSuite cost fields in Claude for Manufacturing**

Claude for Manufacturing onboarding records which NetSuite field holds each kind of cost and the order in which skills read them. It does so because NetSuite is customised and the same idea has several possible homes. The usual fields are these:

| Meaning | Usual NetSuite field | Read order |
|---|---|---|
| Standard cost | `standardcost` (only with Standard Costing on) | 1 |
| Average cost | `averagecost` | 2 |
| Last purchase price | `lastpurchaseprice` | 3 |
| Purchase price | `cost` | 4 |